Marek runs operations at a private equity fund and has no accounting background. A colleague proposes using Claude to fill in a "three-statement" model for a portfolio company, and Marek wants to know which three reports that phrase covers before he agrees.

In the financial-analysis plugin of Anthropic's financial-services repository, the `3-statement-model` command names them. The model that it populates is made up of the Income Statement, the Balance Sheet and the Cash Flow Statement. The command's instruction to Claude is:

```
Load the `3-statement-model` skill and populate a 3-statement financial model (Income Statement, Balance Sheet, Cash Flow Statement).
```

Marek can therefore expect the draft to cover those three statements. He should also plan for someone qualified to check it, because the repository states that every output is staged for human sign-off and that users are responsible for verifying outputs.